**`--add-dir` and `/add-dir`: what they load in Claude Code**

The `--add-dir` flag and the `/add-dir` command add a directory to a Claude Code session. From that directory, Claude Code loads the skills in `.claude/skills/`, plus the contents of `.claude/commands/` and `.claude/agents/`. These loads depend on the `project` setting source, which is on by default. Three things restrict them further: a `strictPluginOnlyCustomization` policy, bare mode, and `--safe-mode`. For example, passing `--add-dir ../cli` brings the skills, commands, and agents stored under `../cli/.claude/` into that session.